Rafael maintains his company's Slack integrations and wants the Claude-in-Slack token usage of one support agent. He pastes her claude.ai user ID into the Claude Tag user filter and doesn't find her activity.

He used the wrong kind of ID. Claude Tag is Claude in Slack, and the `claude_tag_user_ids[]` filter of the Claude API's `GET /v1/organizations/analytics/user_usage_report` takes Slack user IDs, such as `U0123ABCDEF`, not claude.ai user IDs.

```http
GET /v1/organizations/analytics/user_usage_report?starting_at=2026-04-01T00:00:00Z&claude_tag_user_ids[]=U0123ABCDEF
```

Usage that is not Claude Tag never matches, and neither does Claude Tag usage not attributed to a single user. The report also leaves out Claude Tag usage in Slack channels, and it includes one-to-one direct messages only for members who have connected a Claude account. It is a legacy Claude Enterprise plan report that requires an API key with the `read:analytics` scope.